**More budget, but one run stays paused**

After you give a Claude Managed Agents session (beta) more budget, most of its dynamic workflow runs restart and one doesn't. If your interrupt paused that run, a budget change can't be counted on to wake it; ask the agent to resume through a `user.message`. Runs paused by the budget behave predictably: a higher or removed budget resumes them, and the session reports `running` again unless your client owes an answer to a call. Each resumed run, even one with no active thread, announces it with `workflow_run.status_running`.